**My Claude Code project thread stopped with "Reached the turn limit". I figured that's my plan's usage cap and I have to wait for a reset. True?**

No, this one isn't the plan's five-hour or weekly limit. In Claude Code Projects (public beta), "Reached the turn limit" means the thread reached the cap on agentic turns that the `CLAUDE_CODE_MAX_TURNS` variable sets. You can send the thread another message to continue. To change the cap itself, raise the value of `CLAUDE_CODE_MAX_TURNS` or remove the variable in the place where it's set.